`/build-zoom-meeting-app`, a skill in the partner-built Zoom plugin for Claude, opens its workflow with three steps in a fixed order. First, Claude confirms whether the user wants a Zoom meeting or a custom video session. Second, if the user needs actual Zoom meetings, Claude routes the work to the Meeting SDK. Third, Claude pulls in the relevant platform references. The skill is published in the GitHub repository anthropics/knowledge-work-plugins.